`inline-tools-2026-09-15` is the beta header that lets a Claude API request define tools inside a mid-conversation system message. A `tool_addition` block in that message can carry the tool's full definition in this shape:

```
tool: {"type": "tool_definition", "definition": {...}}
```

With it, you can add a tool, change a tool's schema, or move a server tool to a newer version. None of these changes edits `tools` or invalidates the prompt cache. The header also covers adding and removing tools by reference.